**Where Claude's knowledge of your branch comes from in Claude Code**

At the start of a Claude Code conversation, Claude can already see which branch you are on, which branch is the main one, what `git status` reports, the recent commits, and the `user.name` from your git configuration. That information is the git status snapshot, which Claude Code reads as the conversation begins and which is absent in cloud sessions. Guidance on writing commits and pull requests arrives separately, as built-in instructions inside the description of the Bash tool. Both are supplied by default and are governed by the `includeGitInstructions` key.